A customer success manager learns that a client is leaving only when the cancellation email arrives. Looking back, the warning signs were spread across login numbers, help tickets and account notes that she rarely saw side by side.

OpusClip's B2B revenue team, which builds its workflows with Claude Code, was building toward an agent aimed at this kind of blind spot. The OpusClip case study calls it a CSM (customer success manager) account-health watcher. It monitors three kinds of data continuously: usage, support, and CRM (customer relationship management) data. From those it surfaces churn risk, the chance that a customer leaves, or expansion opportunity, before either side has asked. The watcher was one of three proactive agents that OpusClip, an AI video clipping platform, planned as its next step beyond on-demand workflows.